Messages to an art supply store often bury the point. One customer spends four sentences on a mural project before mentioning that the paint order has not shown up. The developer's current prompt is just the message plus a list of labels.

Anthropic's example ticket routing prompt adds two things worth copying. It opens by giving Claude a clearly defined role:

```text
You will be acting as a customer support ticket classification system.
```

After the ticket text, it says what to look for:

```text
Please carefully analyze the above request to determine the customer's core intent and needs. Consider what the customer is asking for or has concerns about.
```

Together these lines tell Claude that its job is classification and direct attention to what the customer wants or worries about. The store's developer places both in the prompt sent to the Claude API, ahead of the formatting instructions and valid intents.